**Worked example: the life of a project in Canopy's API**

This example follows one project through the API specified by the Canopy build plan (`prompts/canopy/BUILD_PLAN.md` in `anthropics/riv2025-long-horizon-coding-agent-demo`, an archived repository built for the AWS re:Invent 2025 demo). Canopy is a JIRA-like project management app.

**Creation.** The client calls `createProject`, a POST to `/projects` whose body follows `CreateProjectSchema`. The `name` is required and limited to 100 characters. The `key` is unique, uppercase and at most 10 characters, such as "CAN" or "PROJ". In code, the request type is inferred from its Zod schema in `shared/src/types.ts`:

```typescript
import { z } from 'zod';
import * as schemas from './schemas';

export type CreateProject = z.infer<typeof schemas.CreateProjectSchema>;
```

**The stored entity.** The response follows `ProjectSchema`. A project has a uuid `id`, an optional markdown `description`, a `leadUserId` for the project lead, and an optional `defaultAssigneeId` that auto-assigns new issues. Its `issueCounter` generates issue keys like CAN-123. The remaining fields are `createdAt` and `updatedAt` dates, a hex `color`, an `icon` (emoji or icon name), an `isArchived` boolean, and a `settings` object for workflow customization and permissions.

**Reading.** `listProjects` is a GET to `/projects` that takes `PaginationSchema` as its query and returns an array of `ProjectSchema`. `getProject` fetches a single project with GET `/projects/:id`.

**Editing.** `updateProject` sends a PUT to `/projects/:id` with a body matching `UpdateProjectSchema`, and the response again follows `ProjectSchema`.

**Deletion.** The fifth project endpoint, `deleteProject`, is a DELETE to `/projects/:id`. It does not send back the removed project. Its response is an inline schema, which `deleteIssue` also uses:

```typescript
z.object({ success: z.boolean() })
```